An additive-only credential for creating rules may be attached to the `metrics`/alerting binding in Anthropic's On-Call Kit, but only under one condition: `ONCALL.md` must record the team's opt-in. No other departure from read-only bindings is allowed. The opt-in status, the date of opting in and the credential's name are all written into `STACK.md`, following its template in anthropics/oncall-kit. The option that permits this credential is called the alert-editor extension.